**Adding one MCP tool versus a whole server's tools**

*Sometimes I want to switch on a single MCP tool mid-chat, and sometimes everything that a server offers. How do I express each in the Claude beta Messages API?*

A `tool_addition` block makes tools available mid-conversation, and its `tool` field has a reference type for each case. For one tool, use `mcp_tool_reference` with `server_name` and the tool's remote `name`, the same pair that an `mcp_tool_use` block carries:

```json
{"type": "mcp_tool_reference", "server_name": "tickets", "name": "search"}
```

To cover every tool in a server's toolset, use `mcp_toolset_reference`, which identifies the server by `server_name` alone:

```json
{"type": "mcp_toolset_reference", "server_name": "tickets"}
```